For as long as 2 hours after a workspace is pointed at your own Amazon S3 bucket for Enterprise Frontier Safeguards (beta), Anthropic's reviewers may still look at that workspace's data. The delay is expected even when setup succeeded. It applies when the Claude Console save or Admin API request that selects the bucket also switches off Anthropic Human Review.